**Mixed message shapes and missing savings**

Dmitri's travel-planning chat stores some messages as plain strings and others as lists of blocks, depending on which part of his code created them. A message may be sent to the Claude API in one shape on one turn and in another shape on the next. He turned on prompt caching and suspects it isn't helping.

Prompt caching works only when the message prefix structure, the earlier part of the message list, is identical between requests. The Claude Cookbook recipe "Session memory compaction" (January 2026) therefore converts every message's content to list format, a list of text blocks, for consistency. Its Python helper does this for each message:

```python
content = msg["content"]
text = content if isinstance(content, str) else content[0]["text"]
content_block: TextBlockParam = {"type": "text", "text": text}
cached_messages.append({"role": msg["role"], "content": [content_block]})
```

For list content, only the first block's text is read.